A long-running turn in the Claude Messages API (`POST /v1/messages`) can be paused by the API. The way to resume is to make another request that includes the paused response exactly as it was received. An application recognizes this case by checking the response's `stop_reason` field, which reports why the response stopped and holds `"pause_turn"` after such a pause.